A code-review helper for a mobile app shop needs the platform's built-in tools and GitHub's tools together. It has no reason to search or fetch web pages, so the developer wants those two abilities switched off.

In Claude Managed Agents, a beta API, one `tools` array can hold both the agent toolset and an `mcp_toolset`, which refers to a declared MCP server by name. In the Ruby SDK:

```ruby
agent = client.beta.agents.create(
  name: "GitHub Assistant",
  model: :"claude-opus-5-6",
  mcp_servers: [
    {type: "url", name: "github", url: "https://api.githubcopilot.com/mcp/"}
  ],
  tools: [
    {
      type: "agent_toolset_20260401",
      default_config: {permission_policy: {type: "auto"}},
      configs: [
        {name: "web_fetch", enabled: false},
        {name: "web_search", enabled: false}
      ]
    },
    {type: "mcp_toolset", mcp_server_name: "github"}
  ]
)
```

On the `agent_toolset_20260401` entry, `default_config` sets the default permission policy to `auto`. The `configs` array addresses individual tools by name, and `enabled: false` turns off both `web_fetch` and `web_search`.